# Briefing for skill authors: where fonts and colors come from in the Small Business plugin

**Subject.** This briefing covers brand and type tokens in `small-business/shared/artifact-style.md`, the style guide for HTML artifacts in Anthropic's Small Business plugin. A token is a CSS custom property that holds a color, font or size.

**Who gathers the brand.** The onboarding skill, `smb-onboard`, does. On reading the business's website it is to extract the dominant background and accent colors and whatever font-family the site declares. The owner sees the result first, and the brand takes effect only after the owner agrees.

**Where it is kept.** Resolved values live in the `## Business context` block, under Brand colors and Logo. A Brand font line joins them when a usable font-family was found. Individual skills read these stored tokens and do not re-derive them.

**What each font token does.**

| Token | Use | Settings |
|---|---|---|
| `--font-display` | Page titles and section headers only, never body copy | Weight 600, `text-wrap: balance` |
| `--font-body` | Anything read as prose | None specified |
| `--font-mono` | Numbers in columns: currency, counts, dates in a table | `font-variant-numeric: tabular-nums` |

**Which sizes are allowed.** Pages keep to seven steps. From smallest to largest they are `--text-xs` at 0.75rem, `--text-sm` at 0.875rem, `--text-base` at 1rem, `--text-lg` at 1.125rem, `--text-xl` at 1.375rem, `--text-2xl` at 1.75rem and `--text-3xl` at 2.25rem. The largest is intended for the one big number on a dashboard and should appear sparingly.